Coinbase is profiled in an Anthropic case study titled "Coinbase enhances customer support and operational efficiency with Claude." The profile gives the industry as financial services, the company size as medium, and the location as North America. It names the Claude Platform as the product Coinbase uses, and it names Google as the partner.